Before recording webinars, an IT administrator who codes wants to work out how many bytes one raw Zoom video frame takes. The zoom-meeting-sdk-windows skill explains the arithmetic for I420 (YUV420), the format in which the Zoom Meeting SDK for Windows delivers frames. The Y plane, brightness, is full resolution, so it holds width × height bytes. The U and V color-difference planes are each (width/2) × (height/2), a quarter of Y.

```cpp
size_t ySize = width * height;
size_t uvSize = ySize / 4;  // (width/2) * (height/2)
```

One full plane plus two quarter planes gives width × height × 1.5 bytes per frame. For a 1280x720 frame, Y is 921,600 bytes, U and V are 230,400 bytes each, and the total is 1,382,400 bytes. Width and height come from `GetStreamWidth()` and `GetStreamHeight()`.